**Q: We've shipped a few video clients before, and now our Zoom Video SDK build for Windows shows tearing and artifacts in the picture. What usually causes that?**

According to the video-sdk/windows skill in the partner-built Zoom plugin (`anthropics/knowledge-work-plugins`), artifacts and tearing come from using the Raw Data Pipe, one of the two rendering approaches that the skill contrasts. The recommended fix is to switch to the other one, the Canvas API. With the Canvas API, you get a user's `IZoomVideoSDKCanvas` and subscribe it to a window handle:

```cpp
IZoomVideoSDKCanvas* canvas = user->GetVideoCanvas();
if (canvas) {
    ZoomVideoSDKErrors ret = canvas->subscribeWithView(
        videoWindow_,
        ZoomVideoSDKVideoAspect_PanAndScan,
        ZoomVideoSDKResolution_Auto
    );
}
```

For choosing between the two approaches, the skill points to its guide `concepts/canvas-vs-raw-data.md`.